**Q: What does Anthropic's analytics agent fall back on when a question has no defined metric?**

It turns to lineage and the transformation graph. Anthropic's data team explained in its June 2026 article on self-service analytics with Claude that when the semantic layer (the compiled metric and dimension definitions) doesn't cover a question, lineage and table ranking take over, with tables ranked by number of references. These let the agent reason about which upstream models feed a concept, which are deprecated and which share grain. The team describes the shift as going from "I don't know the metric" to "I know which governed model to aggregate from." Lineage and the transformation graph are also the backbone of the freshness and provenance signals that the team surfaces in online validation.